Reviewers of a pull request that edits agent, environment or deployment files benefit from seeing what would change on the Claude API before the merge. They need a preview that leaves both the resources and `claude-lock.json` (the record of managed resource IDs) untouched. A passing step says nothing about whether the plan can be applied, since a blocked plan still exits 0, so someone has to read the output. The `ant` CLI produces this preview with `ant apply --dry-run .`.